Six periods are used to compare a household's portfolio with its benchmark and show the +/- gap: quarter to date (QTD), year to date (YTD), 1-year, and annualized figures for 3-year, 5-year and inception to date (ITD). A separate table then lists each account with its type, value, QTD, YTD and benchmark, plus a total row. Together they form the performance summary, Step 2 of the client-report skill in Anthropic's anthropics/financial-services repository.